**HTTP timeouts worry me on very long Claude generations**

*I generate long reports with a big `max_tokens` value through the Anthropic SDK. I'd rather not write event handlers. Am I stuck choosing between timeouts and a pile of SSE code?*

You can avoid both. For Messages API requests with large `max_tokens` values, the SDK requires streaming so that HTTP timeouts are avoided: the streaming call keeps the connection alive with server-sent events.

Handling those events yourself is optional. The SDK has a message-accumulation helper that gathers all of them into one complete `Message`, identical to what `client.messages.create()` returns. In Python you open the request with `client.messages.stream()` and call `stream.get_final_message()`. Code that has no use for text as it arrives never touches an individual event.